Fifty thousand tokens is a floor and 150,000 tokens is a default. A Messages API conversation on Claude Haiku 5.5 can be set to get summarized once its prompt reaches 50,000 tokens but not earlier, and with the default left in place it grows to 150,000 first. Both numbers, as used in Anthropic's October 21, 2026 test on that model, are values of the trigger for compaction at a token threshold.